**I set the model in my config, so I just copy that string onto every eval row. Why would I read it from the response?**

The config tells you what you requested, while the response tells you what was served. In a `/claude-api build-eval` runner for a Claude app, each `results.jsonl` row should take `model` from the response, which makes a swap that didn't take effect visible.

Assert on it as well. If the response's `model` differs from the requested one beyond documented alias-to-snapshot resolution, fail the attempt loudly, because a silent substitution such as a provider fallback or capacity reroute invalidates the comparison. A silent fallback may not show in response fields at all. Where your provider exposes usage or billing records, cross-check the aggregate against them.